The AI Fluency Framework is taught in AI Fluency for Students, a Claude Academy course. It also goes by the name 4D Framework, because it consists of four competencies that each begin with the letter D: Delegation, Description, Discernment and Diligence. The course presents these four as the foundation of AI fluency. They work together to create genuine AI Fluency, and students learn to apply them to their own interactions with AI.